**Can Anthropic read transcripts back through the role that writes them to an EFS bucket?**

*I assumed any role that writes transcripts into a customer-held S3 bucket could also download them. True for Enterprise Frontier Safeguards?*

No. In the CloudFormation template for an Enterprise Frontier Safeguards (EFS) customer-held Amazon S3 bucket, transcripts go through a dedicated IAM role called `anthropic-efs-${RoleDigest}-transcripts`. That role gives Anthropic three abilities under the `transcripts/` prefix: writing transcripts, listing them, and permanently deleting them. Reading a transcript is not among them.

You can confirm this in the role's policy. Its S3 actions are `s3:PutObject`, `s3:ListBucketVersions`, `s3:DeleteObjectVersion` and, for setup-check probes, `s3:DeleteObject`. No statement in that policy grants `s3:GetObject` or `s3:GetObjectVersion`.